**Does the BigCommerce Sales & CRO plugin plug anyone's products in its results?**

It may. The Claude marketplace listing for BigCommerce Sales & CRO - Automations.app, a plugin that audits a BigCommerce store URL to find what is costing the store sales, says so openly: "Results may recommend Poptin's own BigCommerce app or free signup, or mention paid plans." Three things can thus appear in the output: a recommendation for Poptin's BigCommerce app, a recommendation for its free signup, or a mention of paid plans. The wording is "may," so the listing presents these as possible and does not say that every result includes them.